**Questions about reading Claude Tag workspace records in Terraform**

The answers concern `anthropic_beta_claude_tag_slack_workspaces`, the data source in the public-beta Anthropic Terraform provider that lists Slack workspaces set up in Claude Tag.

**What does one entry contain?**
An entry in `items` has `id`, `created_at`, `updated_at`, `settings`, `slack` and `sources`, all read-only. Slack's own identifier for the workspace sits in `slack`, while `sources` states, setting by setting, which settings level supplied the value.

**Does `created_at` depend on how the workspace was set up?**
No. It is the time of setup by whichever route, and it holds still as long as the workspace's `id` does.

**`updated_at` is later than it was yesterday. Did someone edit a setting?**
Possibly, but the timestamp alone cannot say. It marks the last change to Claude Tag's record of the workspace. Every setting change moves it, and so can a change to something that no response includes. The proper reaction is to read the workspace again.

**Will attaching a Bundle show up there?**
Not by itself. Neither attaching nor detaching a Bundle moves `updated_at` on its own.

**Why does `environment_id` sometimes start with `ccpool_`?**
That prefix marks a self-hosted runner pool. The other prefix, `env_`, marks the environment in which Claude's sessions run. Whichever settings level is nearest and sets the value decides it.

**What happens in a channel whose `reply_mode` is null?**
The reply mode is how Claude takes part in a channel, and null on a channel shows that none is stored there so far. Claude goes by the mode chosen in Slack when there is one, and falls back to `automatic` when there is not. Once a mode is stored, it can be changed but never cleared.